# Two kinds of credential in a self-hosted Managed Agents setup

A `self_hosted` environment in Claude Managed Agents (beta) raises two separate credential questions. The first is how the worker, your process that claims work and runs tools, proves its identity. The second is how the agent's tools obtain secrets for outside services.

## The worker's identity

On the two cloud-provider platforms, an environment key generated in the Console is not usable, and each has its own scheme.

| Platform | Authentication | Permission to grant |
|---|---|---|
| Claude Platform on AWS | AWS IAM (SigV4), or an API key generated in the AWS Console | Managed policy `AnthropicSelfHostedEnvironmentAccess` on the worker's principal |
| Claude Models on Google Cloud (Anthropic managed) | Google Cloud credentials, in a worker that you write yourself | `roles/claude.user` on the project |

The Google Cloud role deserves attention for its breadth. A worker that holds `roles/claude.user` has access across all workspaces in that project. Granting `roles/claude.admin` works too, at the cost of adding organization-level access. Since the role cannot be narrowed to a single workspace, the project is the unit of separation. If a payments team and a search team need separate access, each gets its own project, and with it its own Anthropic organization.

## Secrets for the agent's tools

In a `cloud` environment, where Anthropic runs the container, a Vault `environment_variable` credential is substituted as traffic passes through Anthropic-managed egress. A self-hosted sandbox sends its traffic through your network, which leaves Anthropic nowhere to perform the substitution, so this credential type is not yet supported there. Two substitutes exist for self-hosted sessions: MCP credentials, or a custom tool that runs on the host side.